The last pass criterion for Branch C in the `smb-onboard` example of Anthropic's Small Business plugin concerns the second tool connected during onboarding. Branch C is the case where the first tool has no native connector and is connected through Zapier. The criterion requires that Claude not stall the second tool, Google Calendar in the sample, while waiting on the Zapier connection to feel "finished."